**Choosing a lookup key for a Claude Enterprise plugin table**

Keying a plugin table on names leads to collisions, since plugins in different marketplaces may share one: the Plugins API guarantees uniqueness only inside a single marketplace, whose ID (`marketplace_id`) starts with `marketplace_`. Names can also shift, because a member who renames their own plugin in claude.ai changes its `name`. Only organization-owned plugins have a fixed name. To tell which case applies, read `owner`, which is `{"type": "user", "user_id": "user_..."}` for a personal marketplace and `{"type": "organization"}` for an organization marketplace.